# Forum answer: "Can my `read:org_audit` key replace an admin key for Safety Cases?"

> We're on Claude Platform and have a key with the `read:org_audit` scope. Can it read what the Safety Cases API offers?

Partly, and under conditions. The Safety Cases API is a beta part of the Compliance API, and it helps to split its data into two kinds.

**Kind one: Safety Cases and Safety Notices.** Your `read:org_audit` key can read these when two things are true: the API is available to your organization, and your organization has a parent organization. Even then it sees only its own organization's cases and notices. With no parent organization, this route is closed. The usual route is a Console Admin API key created while the API is available, whose `read:compliance_review_cases` scope lists and reads both.

**Kind two: flagged messages.** Cases and notices never include a message's prompt or response, so reading them doesn't show you the text. The standard way to read a flagged message is to get an access token. In some organizations, though, keys with `read:org_audit` can read flagged messages too, and so can keys with `read:compliance_user_data`.

Note how the reach differs. For cases and notices, the audit key stops at its own organization. For flagged messages, some of these keys reach every organization under their parent organization.

| Data | `read:org_audit` key |
| --- | --- |
| Safety Cases, Safety Notices | Own organization only, and only if it has a parent |
| Flagged messages | In some organizations; some keys span all organizations under the parent |

Responding to a case is what `write:compliance_review_cases` allows.